**Q: Which connector fields should I flag on our Claude Enterprise Analytics API dashboard because of the November 20, 2026 session change?**

That change to Chat and Cowork unified touched two endpoints. In List User Activity, `connectors_used_count` and `distinct_connectors_used_count` split like messages in most chats: into `chat` before the session started and `sessions` after. Each total across both objects could rise or fall.

In Get Connector Usage, `individual_auth_distinct_user_count` and `managed_auth_distinct_user_count` could leave out some users of chats the change reached, and so drop. A fix reported on November 23, 2026 restored most of those users for most organizations, for data from November 19, 2026 (UTC) onward.

Other counts from the connector, skill, and plugin usage endpoints could move either way.